**Writing error handling around Claude Tag channel removal. What happens right away, what lags, and which status codes should my code expect?**

Removal through the Claude Tag API (beta, Claude Enterprise organizations only) happens in two stages. The Slack channel's settings and Bundle attachments are gone at once. The other data being removed, such as sessions, memory, and routines, is deleted in the background.

Two status codes mean different things. After a successful removal, requests that use the channel's ID return `404`, which is the expected result. A `400` on the removal request itself calls for checking the channel removal rules; for instance, the API usually refuses a removal while Claude is on. For other failures, consult Claude Tag API troubleshooting.